A museum's cataloguing tool has Claude describe scanned posters. In the eval report, most scans appear right in the page, yet a few high-resolution ones show up only as links, and the developer starts hunting for a typo in their paths.

File size is the likelier explanation. The claude-api skill's full eval report viewer (`build-report.mjs`, from the `/claude-api build-eval` workflow) embeds an attachment in `report.html` when the file is under roughly 2 MB. Anything larger is left as a download link. The threshold is approximate, so check the sizes of the linked scans before touching the runner.

Each attachment's `ref` should still be relative to the flow root, `.claude/hillclimb/<flow>/`, whichever side of the limit the file falls on. The inlining applies to the full viewer only, since the lite report from `build-report-lite.mjs` renders no artifacts regardless of size.